**"The fastest-growing" versus "one of the fastest-growing"**

Two words separate these phrases, and one hurried agent checking a whole report will often treat them as equivalent. Catching the gap does not call for a smarter model. It calls for a different arrangement of the work: give the claim to a verifier agent whose context holds nothing else, then have a skeptic agent challenge any confirmation. The Claude Cookbook plants this exact mismatch in a draft investor update and checks it with a Claude Code dynamic workflow, which enforces that arrangement in its orchestration script.